Restocking a café's pantry is the job of an agent that orders from supplier websites through Claude's browser use toolset. It runs fine in a small window, but once the window is maximized on a large monitor, requests start failing with a validation error. The developer is puzzled, because the same large capture sent as an ordinary image in a message goes through.

Ordinary oversized images are resized automatically by the Claude API by default, up to its request limits. Screenshots and zoom images handed back to the browser use or computer use toolsets are the exception. When such an image arrives in a `tool_result` and exceeds the model's limits, the API rejects it and does not shrink it.

The application has to resize each capture before returning it, then scale the coordinates Claude returns back to the screen's dimensions before clicking.